**Four misconceptions about Claude Platform OAuth**

**"Every product that calls Claude has to register an OAuth app."** It doesn't. A product that calls Claude with its own organization's credentials needs no OAuth app, since regular Claude API authentication handles that case. An OAuth app, the registration of a product with Anthropic, matters when people approve the product's request with their own Claude account.

**"Signing in with Claude is the billing feature."** These are separate features of Claude Platform OAuth. Signing in with Claude lets users create an account in your product and log in to it with their Claude account. Having customers pay for Claude usage through their own Claude organization is the job of Linked billing.

**"Once the app is set up for sign-in, any Claude user can use it."** Setup for sign-in is the first step, followed by letting people sign up from your connector or sign in from your product. Opening the app to any Claude user takes one more action: publishing it for review.

**"An OAuth app is all that Linked billing takes."** Three things must be in place. You need the OAuth app and an identity provider that issues tokens to your back end, and each customer needs a Claude organization that pays Anthropic directly.

All four points describe a beta. Claude Platform OAuth is prerelease software whose endpoints, parameters, and behavior can change, and it might not be suitable for production use.